# Design note: four alternatives that MCP SEP-2207 turned down

**Context.** SEP-2207 (created 2026-02-04, Final) gave Model Context Protocol (MCP) implementations guidance on refresh tokens and on `offline_access`, the scope from OpenID Connect (OIDC) that lets a client explicitly request one. The accepted design has clients advertise the `refresh_token` grant and optionally add the scope, while MCP Servers leave the scope out of what they publish. The SEP records the design as accepted, and later protocol changes appear in the current MCP specification.

Four other designs were considered and rejected.

| Alternative | Reason for rejection |
| - | - |
| Mandate `offline_access` in resource responses | It misrepresents the resource's requirements and creates an anti-pattern. |
| Always issue refresh tokens | It ignores client capabilities and Authorization Server security policies. |
| Write a separate OIDC-specific specification | A unified approach covering both pure OAuth and OIDC deployments was preferred. |
| Provide guidance for Authorization Servers | That guidance can vary, so the OAuth and OIDC specs are relied on for it. |

**Who asks.** The first rejection keeps the MCP Server, acting as the protected resource, out of the request. The scope expresses a client's desire for long-lived access and is not something a resource requires.

**Who decides.** The second and fourth rejections leave the decision with the Authorization Server. It is not obliged to issue a token to everyone, and someone looking for its rules is sent to OAuth and OIDC, not to this SEP.

**How many documents.** The third rejection means an implementer follows one set of guidance, whether or not the Authorization Server implements OIDC.